**Can a restore test rescue a backup that threw an error?** *My pre-upgrade dump of self-hosted Claude Managed Agents reported a problem. If the file loads in a test, I'd like to carry on.*

No. Any error while making the backup means it isn't usable, so don't continue with that file. Find the cause, fix it, and run the backup again until it finishes with no error. Remember when rerunning that `age`, the encryption tool, overwrites an existing output file, so use an unused name.

Testing the backup is a separate, optional step that confirms the backup loads, and it doesn't replace the rerun. The rule is strict because starting the new release migrates the database schema irreversibly, and rolling back might mean restoring this backup.